The systems administrator at an architecture studio has blocked out Friday morning to connect the studio's login system to Claude. Her checklist starts with the login connection and leaves "prove we own our email domain" for later.

That order won't work. Domain verification is required before single sign-on (SSO) can be configured for Claude or Claude Console, so it belongs at the top of the list. Domains are verified at the level of the parent organization, the entity that stores SSO settings shared across Claude or Console organizations. Once a domain is verified, other parent organizations can't claim it. If another department later wants SSO on the same email domain, it can't verify that domain under a different parent. Its organization can instead be linked to the studio's existing parent and share that verification.